# Choosing where Code tab sessions run in Claude Desktop

A session is one conversation in the Code tab of Claude Desktop, where Claude Code runs. The session type decides where code is processed, where conversations are sent, and what a Windows virtual desktop (VDI) must support.

**Local sessions** process code on the user's own machine. Conversations and code context go to whichever model provider the deployment configures, which is Anthropic's API by default. On a Windows virtual desktop, a local session needs no nested virtualization.

**Cloud sessions** process code on Anthropic-managed infrastructure, unless the organization routes them to a self-hosted environment. Self-hosting changes where the session runs but not where the model requests go: cloud sessions in either location send conversations and code context to Anthropic's API for processing. Nested virtualization isn't required.

**SSH sessions** follow the same provider rule as local ones, sending conversations and code context to the configured model provider, with Anthropic's API as the default. They also work on virtual desktops that lack nested virtualization.

**WSL sessions** do need nested virtualization on a Windows virtual desktop, because WSL uses a virtual machine inside that desktop. Cowork has the same requirement for its own virtual machine. Claude Desktop itself can be installed and started without it.

Two decisions follow from these rules:

- When the deployment configures a model provider other than Anthropic's API and work should go to it, pick local or SSH sessions.
- When Code tab work should run on remote machines instead of on the Windows virtual desktops, turn off local sessions and distribute SSH connections to users.